Sometimes a Claude Managed Agents client has no way to separate a script from API keys, Claude API access tokens or a self-hosted worker's cloud credentials, so a `user.tool_confirmation` might come from the script itself. The fallback is a record kept by the client: save what the user answered first, then send the answer. That saved answer is what gates execution of a call whose permission is `ask`.